`change.md` and `change.patch` are the per-variant files behind the diff drawer in the full eval report viewer of the claude-api skill. The drawer appears after a click on any non-baseline row of the Summary table and should show that variant's diff along with its rationale. If it opens empty, those files are missing for the variant. The check applies when the report has more than one variant.